Consider a developer who has several hundred contracts to summarize and is building on Claude Managed Agents, where the agent loop runs on Anthropic's orchestration layer. A task of that size, or one that pulls from many sources, suits an approach in which the agent puts many agents to work phase by phase. Managed Agents offers that approach under the name dynamic workflows.